# How to Take a Prompt from Idea to API Call in the Anthropic Console

Anthropic says that the quality of a prompt plays a significant role in how successful a model's responses are for a given task. The Anthropic Console supplies tools to write, evaluate, and optimize prompts more efficiently. The steps below use several of them in sequence.

**Step 1: Get a first draft.** If you have no prompt yet, use automatic prompt generation. You describe what you want to achieve, and the Console has Claude write the prompt, applying prompt engineering techniques such as chain-of-thought reasoning. Anthropic's stated aim is a prompt that is effective, precise, and reliable.

**Step 2: Shape it in the Workbench.** The Workbench is the Console's interactive environment for testing API calls. There you can structure the prompt, incorporate examples, and integrate external tools.

**Step 3: Evaluate it.** Check the prompt against real-world scenarios. The Console can generate test cases automatically and display outputs side by side for comparison. You can run test suites and grade the quality of the responses, which gives you data for deciding which prompt to deploy.

**Step 4: Export it.** Once the prompt is final, click "Get Code." The Console returns a production-ready API call that, according to Anthropic, you can deploy immediately.